**Q: Post-build step for a Zoom Video SDK Windows project: what goes in it?**

The Zoom plugin's Build Errors Guide, in Anthropic's knowledge-work-plugins repository, recommends two `xcopy` commands. They go in Visual Studio under Build Events → Post-Build Event → Command Line:

```cmd
xcopy /Y /D "$(SolutionDir)SDK\bin\*.*" "$(OutDir)"
xcopy /Y /D "$(ProjectDir)config.json" "$(OutDir)"
```

The first command copies the SDK binaries from `SDK\bin` to the output folder, and it is also the guide's fix for the message that `sdk.dll` was not found. The second copies the config file, `config.json`, to the same output folder. The two lines start from different places: the binaries come from `$(SolutionDir)` and the config file comes from `$(ProjectDir)`.